A machine learning engineer notices that her pipeline sends every job, from routine summaries to critical decisions, to the same large model, and the bill shows it. She wants to see how another team divided the work. Vega's Claude customer case study describes one division. The cyber defense company matches each layer of its pipeline to the Claude model tier that fits it. Confirmed alerts, where the stakes are highest, receive the deepest reasoning. High-volume work such as log analysis and summarization runs on lighter, faster tiers.

Co-founder and CTO Eli Rozen described the effect on both sides: "Customers feel this as speed and precision at scale; our own team feels it as being able to keep unit economics reasonable, while ensuring cyber defense engineers have frontier-level answers where it counts."